Twenty turns into a tutoring chat running on `claude-sonnet-5-6`, an app decides that answers should become shorter. Writing that rule as user text would not give it the standing of a system instruction, and rewriting the start of the prompt would discard cached work. The Claude Messages API has a third route on supported models: add a message whose `role` is `"system"` to `messages`, at the position where the rule becomes relevant. The earlier prefix is still served from the prompt cache on the next request. This appended entry is a mid-conversation system message.